**Design note: choosing delivery modes for a Claude-based assistant**

Our product has a live chat view, a tool-calling agent and a nightly job, and it may be deployed on more than one cloud. This note records how each part receives Claude's output.

**Chat view.** We use Messages API streaming, which delivers a response incrementally. It works with every Claude model on the Claude API, Amazon Bedrock, Amazon Bedrock (bedrock-runtime), Claude Platform on AWS, Claude Models on Google Cloud in both the Anthropic managed and Google managed forms, and Microsoft Foundry. Model choice and platform choice therefore do not block this feature.

**One platform caveat.** Streaming normally uses server-sent events (SSE). Amazon Bedrock's `bedrock-runtime` endpoint streams for all models, yet what it sends is not plain SSE. A client that reads raw SSE cannot be assumed to work there unchanged.

**Thinking output.** When a response includes thinking, that content streams through `thinking_delta` and `signature_delta` events. Our event handler needs to recognize both alongside `text_delta`.

**Agent tool calls.** Latency matters while Claude writes tool input. Fine-grained tool streaming sends the tool input JSON with no server-side buffering, which reduces that delay, so it is the option to evaluate for the agent.

**Nightly job.** This job sends a large number of requests, and nobody waits for the answers in real time. Batch processing suits it, since it works through high request volumes asynchronously.